**Got `stop_reason: "pause_turn"` from the Claude API while using server tools. Meaning?**

It means Claude's work is unfinished. Server tools such as `web_search` and `code_execution` are run by Anthropic in an internal loop, where the model calls a tool, looks at the output and may call again. That loop is capped at a limited number of iterations. When Claude reaches the cap while still iterating, the API returns the response with `stop_reason: "pause_turn"` in place of `"end_turn"`. Don't treat that response as the final answer. Send the conversation again with the paused response included, and Claude can carry on.